`zoomSdk.getMeetingUUID()` gives a Zoom App the UUID of the room the user is currently in, returned as `meetingUUID`. In the Zoom plugin's breakout room example it is called once for the current room, and then again inside the handler for `onBreakoutRoomChange`, the event fired when a user moves between rooms. The handler passes the new UUID to `loadRoomState` to re-initialize room-specific state.

```javascript
const { meetingUUID } = await zoomSdk.getMeetingUUID();

zoomSdk.addEventListener('onBreakoutRoomChange', async (event) => {
  const { meetingUUID: newUUID } = await zoomSdk.getMeetingUUID();
  await loadRoomState(newUUID);
});
```